**The local session timestamp that retention leaves alone**

As a Claude Compliance API local session crosses its child organization's retention boundary, inference calls disappear from the oldest end. That changes `created_at`, which tracks the earliest retained call. The timestamp of the last retained call stays untouched by retention until every call in the session has aged out. This second value, an RFC 3339 UTC timestamp that is never earlier than `created_at`, is the `updated_at` field.